A fitness studio's booking app still shows an old status for yesterday's online class, and the logs reveal that Zoom's notification never arrived. The freelance developer who built the app needs to notice such gaps and fix the record.

In the Zoom plugin's reference "Distributed Meeting Creation and Event Processing with Fallbacks" (GitHub repository anthropics/knowledge-work-plugins), the fallback matrix says a missing webhook event is detected via reconciliation lag, meaning stored state that has fallen behind. The fallback is to poll the Zoom REST API and repair the projection, the meeting state built from events. The example `reconcileMeetingState` function fetches `https://api.zoom.us/v2/meetings/` plus the meeting ID, then merges the result into the stored record:

```ts
const merged = {
  ...projected,
  status: apiState.status || projected.status,
  topic: apiState.topic || projected.topic,
  hostId: hostUserId,
  reconciledAt: Date.now(),
};
await deps.stateStore.put(meetingId, merged);
```